A data engineer named Tomás has a Ruby program that cleans up CSV exports, and he wants an agent to run it instead of rewriting the logic on every request. In the Agent Skills format, where a skill is a directory built around a `SKILL.md` file, executable code belongs in the optional `scripts/` directory. Agents can run what is placed there, so the cleanup program would sit beside the instructions that call for it. His choice of language needs a check first. The format has no fixed list of supported languages, because support depends on the agent implementation that uses the skill. Python, Bash and JavaScript are common options. Tomás should confirm that his agent supports Ruby, and if it doesn't, port the program to a language it does support.